**Worked example: relabeling a stalled session and letting it finish**

A Claude Managed Agents session on Amazon Bedrock (beta) is preparing a claim report. It was created with a budget, an enforced spend ceiling, and that budget has stopped its work. The operator wants a clearer name for the session and wants the work completed.

The first call to the Update Session endpoint sets the title, using curl's SigV4 signing:

```bash
curl https://bedrock.$AWS_REGION.amazonaws.com/anthropic/v1/sessions/$SESSION_ID \
    -H 'Content-Type: application/json' \
    -H 'anthropic-version: 2026-10-21' \
    -H 'anthropic-beta: managed-agents-2026-04-01' \
    --aws-sigv4 "aws:amz:$AWS_REGION:bedrock" \
    --user "$AWS_ACCESS_KEY_ID:$AWS_SECRET_ACCESS_KEY" \
    -H "x-amz-security-token: $AWS_SESSION_TOKEN" \
    -d '{"title": "Claim 2291"}'
```

"Claim 2291" fits the allowed length of 1 to 500 characters. Because the body omits `budget`, the ceiling is kept.

Next, the operator considers the budget. A budget object would replace the ceiling, while null would remove it, and a removed budget can never be re-added to this session. The operator decides that no cap is needed and repeats the same command with a different body:

```json
{"budget": null}
```

The title is absent from this body and remains "Claim 2291"; sending `"title": null` would have left it alone as well. Assuming the service supports the `budget` field, the change restarts the work that the budget had stopped. The operator sends no new event, since the budget change is enough to resume it.